The Video SDK UI Toolkit reference is a file in the `video-sdk` skill of the Zoom plugin, a partner-built Claude plugin kept in the GitHub repository anthropics/knowledge-work-plugins. It describes Zoom's pre-built, low-code video chat interface, which is powered by Zoom Video SDK. Its table of sample repositories has four rows, one per web framework: React, Angular, Vue.js and Vanilla JS. Each row links to a repository on GitHub under the `zoom` organization.